A reconciliation analyst at a mid-sized fund is about to write down, for the first time, instructions that teach Claude one of her team's recurring jobs. She wonders whether there are standard shapes for laying out such instructions, or whether she has to invent a structure herself.

Anthropic's anthropics/financial-services repository on GitHub has a short guide for this. Inside the financial-analysis plugin is a skill called skill-creator, and its reference file workflows.md, titled "Workflow Patterns", describes two patterns for writing skills. Sequential workflows are for complex tasks, which get broken into clear steps taken in order. Conditional workflows are for tasks with branching logic, where Claude is guided through decision points. The analyst can find the file at `plugins/vertical-plugins/financial-analysis/skills/skill-creator/references/workflows.md` and pick the pattern that fits her job: steps in a row, or a choice between paths.